Reconnecting after a dropped event stream, removing duplicates by comparing with `events.list`, and responding when `agent.tool_use` or `agent.custom_tool_use` arrives are jobs for application code that drives Claude Managed Agents sessions (beta). The Anthropic SDK is the right tool for them. A demo or a quick hands-on look at a session asks for less, and there the shell loop that pairs `ant beta:sessions:events stream` with `ant beta:sessions:events send` in the `ant` CLI is a good fit.